**Q: My clinic doesn't fit a standard category. How does `/legal-clinic:build-guide` handle that, and what will the file be called?**

A: The skill, from the legal-clinic plugin in Anthropic's claude-for-legal repository, asks the supervising attorney which clinic the guide is for. The choices are Immigration, Housing, Family, Transactional, Criminal defense, Consumer and Other. If you answer "Other," it asks for a short name, and that name becomes the guide's filename in lowercase, hyphenated form. Two examples of the pattern:

```
immigration-removal-defense.md
transactional-nonprofit.md
```